**Q: What changed for MCP servers in Claude Code 2.1.139? I maintain a few and want to know what to expect.**

A: Three things changed. First, stdio MCP servers receive `CLAUDE_PROJECT_DIR` in their environment, which matches what hooks get, and plugin configs can reference `${CLAUDE_PROJECT_DIR}` in commands.

Second, the Reconnect action in `/mcp` picks up edits to `.mcp.json` without a restart of Claude Code. When reconnecting fails, it shows the HTTP status and the URL.

Third, reconnect retry for remote MCP servers that hit transient failures was enabled for all users in that release.